**Continuing with Claude after the weekly limit**

Hitting the weekly limit on a Claude Pro, Max, or Ultra plan doesn't have to stop work, and neither does using up a five-hour session limit or, on Max and Ultra, the Fable weekly limit. Requests can move to pay-as-you-go pricing instead. They continue until monthly spending reaches the cap the subscriber set, or until the balance is empty and auto-reload isn't on to buy more. The feature that must be enabled for this is usage credits.